The Claude Managed Agents path of Claude for commerce runs on the Claude API. Claude for commerce is an open-source blueprint that implements a shopping agent and a merchant agent three times: on the Messages API, on the Claude Agent SDK, and on Claude Managed Agents. The wider set of platform choices belongs to the first two runtimes. Those can target Amazon Bedrock, Claude Models on Google Cloud (Google managed), or Microsoft Foundry, or go through your own gateway, in addition to the Claude API.